**Q: A teammate's pull request cleans up our Claude API prompt and is titled "latency win." Surely deleting clutter is harmless and doesn't need the testing we'd give a model swap?**

It needs the same evidence as any other latency change. An edit that shortens or cleans a prompt is only a proposal until two things are shown on your workload: the project's eval confirms that quality held, and a measurement confirms that the wait fell. No change counts as safe or unable to alter answers until the eval says so.

Time the old prompt beside the new one in the same run, on the same tasks and from the same client, because latency varies with traffic load and time of day. If the difference sits inside the noise, the result is "can't tell." Without an eval, label any timings "quality not checked."